**If I only read one piece of code in the Claude Agent SDK workshop repo, which should it be?**

Read `build_options()` in `01-guided-demo/agent.py`. It's the teaching centerpiece of anthropics/agent-sdk-workshop. The function is divided into blocks, and each block shows exactly which field of `ClaudeAgentOptions`, the options object in the Python Claude Agent SDK, gets populated when a capability is switched on.

The stated goal is that an attendee reads the function from top to bottom and comes away knowing the full API surface. Everything else in the repo is there to get people to that moment. The function is written to be read, with little abstraction and plenty of comments.